After moving a virtual auction site to a new server, Darnell finds that its embedded meetings reject the app's credentials. He is unsure whether a setting was copied wrongly or something simply went stale.

The Zoom Meeting SDK troubleshooting guide, included in the partner-built Zoom plugin in Anthropic's `knowledge-work-plugins` repository, separates three authentication issues. When auth fails, the possible cause is invalid credentials, and the step is to check the SDK Key and SDK Secret, the app's pair of credentials. A token reported as expired suggests that the JWT, the token behind the signature, is too old, and a freshly generated signature solves that. A signature reported as invalid suggests that the wrong secret was used, so the SDK Secret needs verifying.

Darnell reads the exact message first, then either compares the key and secret on the new server or generates a new signature.